**Before I spend an afternoon on "Build an agent that thinks across tool calls", what do I actually end up with?**

You end up with a small inventory agent. That is the sample project in this Anthropic example for thinking on Claude Platform, and it demonstrates two behaviors. First, the agent reasons between tool calls. Second, it keeps that reasoning from one turn to the next.

Thinking is the work that Claude does before it answers, and the response represents it in thinking blocks. Those blocks matter for a project like this one: you must store them and send them back during a tool loop. In other turns, sending them back is recommended, because the models that keep earlier blocks use that reasoning.